**The life of a conversation in the new unified Claude experience**

The new unified Claude experience, listed as Chat and Cowork unified in the admin settings of Enterprise plans, begins every conversation as a chat. When a task needs to run code or work with files, Claude continues that conversation in a cloud session, which runs in an isolated sandbox that Anthropic manages. Retention works from the conversation.

A conversation stays until the member deletes it. If the organization has set custom data retention in Organization settings, that setting also decides how long the conversation is kept. It governs conversations, projects, and artifacts, and the shortest period allowed is 30 days. The clock runs from the most recent activity, whether that activity happened in the conversation itself or in any cloud session Claude started from it.

Conversations inside a project are deleted with the project. That happens when the user deletes the project, or once the project and every conversation in it have been inactive for the project's retention period.

Whichever route removes a conversation (the member, deletion of its project, or the retention period), the cloud sessions Claude started in it go too, transcripts included. That cleanup finishes in the background after the conversation is removed. A Cowork cloud session that a member started directly is different: custom data retention doesn't cover it, even inside a project, and it remains until the member deletes it.

The end of a retention period isn't an exact deletion time. Deletion happens after the period ends, and the deleted data is removed from Anthropic's back-end systems. As with chat, Anthropic may keep content that its trust and safety systems flagged or that the law requires it to retain.